Before approving a new integration for his company's Claude users, an IT administrator wants a quick inventory: how many actions does it expose, how can he recognize them, and do any of them change data?

For the Drata plugin, the Claude marketplace listing shows 24 tools, and every name begins with the prefix "Drata_". After the prefix comes a verb, which sorts the tools into five groups. Four tools create records in the Drata platform, four delete them, three get them, twelve list them, and one looks something up. Examples are Drata_createRisk, Drata_deleteVendor, Drata_getCompany, Drata_listDevices and Drata_lookupUserIdentity. The administrator can spot the plugin's tools by the shared prefix, and the verbs tell him that the set includes create and delete actions as well as ones that read records.